Last quarter a meal-kit company deleted `skills/holiday-menus/` and `environments/old-sandbox.yaml` from its repository. Both resources still exist in the workspace, and the developer wonders whether the sync is broken.

It is not broken. With `ant apply`, the CLI command that manages Claude API resources from files, deleting a file leaves its resource in place and prints a warning. Removal happens only on request:

```bash
ant apply --prune
```

What pruning does depends on the kind. A skill is deleted, while any other kind of resource is archived. Here the holiday-menus skill would be deleted and the sandbox environment archived.

Renames follow from the same rule. If the developer moves `agents/chef.md` to `agents/planner.md`, `ant apply` sees a newly declared resource and creates it, and the old agent stays until a run with `--prune` removes it.